**We run Claude Code on Amazon Bedrock. I figure `maxEffortLevel` only limits the `/effort` command, and only on Anthropic's own API. Can't a developer just pass `--effort`?**

The cap reaches further than that. `maxEffortLevel` (Claude Code v2.1.267 or later) limits a session's effort level, meaning how deeply Claude reasons, on every provider, Amazon Bedrock, Google Cloud's Agent Platform and Microsoft Foundry included. A request for something higher runs at the cap whether the level came from `/effort`, the `/model` picker, `--effort`, the `CLAUDE_CODE_EFFORT_LEVEL` variable, the `effort` frontmatter of a skill or subagent, or the model's own default.

It isn't airtight, however. Claude Code enforces the limit on the client side, and some requests can run above it.